A sports league's developer has the second machine for Claude's fixture-lookup tools nearly ready but no credential for it, and he considered reusing the original machine's.

On a Claude Enterprise MCP tunnel, an added Docker Compose host needs a connect token named for that host. He asks an Owner (Owner or Primary Owner) for one, then stores it in `data/connect-token` from the deployment directory:

```bash
(
  sudo -v && printf 'Connect token: ' && read -rs TOKEN; echo
  [ -n "$TOKEN" ] && printf %s "$TOKEN" |
    sudo install -m 0400 -o 65532 -g 65532 /dev/stdin data/connect-token &&
    sudo ls -l data/connect-token
)
```

The script reads the token at a prompt and writes the file with mode `0400` and owner and group `65532`. The closing listing should show the current time and a size above zero, which tells him the token was written.